**`default_config` and `configs` in a least-privilege toolset (Python)**

In the Claude Managed Agents (beta) toolset, `default_config` holds the fallback settings and `configs` holds per-tool settings. The Python entry below disables every built-in tool by default, then enables three. Because `default_config` sets `always_ask`, the policy that holds a call for approval, any tool enabled later without its own policy uses `always_ask`.

```python
tools = [
    {
        "type": "agent_toolset_20260401",
        "default_config": {
            "enabled": False,
            "permission_policy": {"type": "always_ask"},
        },
        "configs": [
            {"name": "read", "enabled": True,
             "permission_policy": {"type": "always_allow"}},
            {"name": "write", "enabled": True,
             "permission_policy": {"type": "auto"}},
            {"name": "web_fetch", "enabled": True,
             "allowed_domains": ["help.example.com"],
             "permission_policy": {"type": "auto"}},
        ],
    },
]
```